Mateo, a DevOps engineer, wants to keep his organization's Anthropic access setup in version control. His Rust tool is meant to read the defined roles and also write new ones, but he can't find a method for the writing half.

That method isn't there. In the Anthropic Rust SDK, the beta resource `client.beta().organization().rbac_roles()` for RBAC (role-based access control) roles only reads. It has no create, update or delete method.

It has two methods. `list(RbacRoleListParams)` sends `GET /v1/organizations/rbac_roles` and returns `Page<BetaRbacRole>`. `retrieve(RbacRoleRetrieveParams)` sends `GET /v1/organizations/rbac_roles/{rbac_role_id}` and returns one `BetaRbacRole`.

```rust
// params: RbacRoleListParams
client.beta().organization().rbac_roles().list(params).await
```

With this resource, Mateo's tool can export the roles but cannot change them.